**I'm planning a trip and honestly all I've got so far is "things to do in Paris". I assume that's too vague for the Viator app in Claude, and I need to pick a specific tour first?**

No, a broad idea is a fine place to begin. Viator's listing in the Claude marketplace uses "things to do in Paris" as its own example of a starting point. You tell the Viator app where you are going and what interests you, and it helps you explore relevant options from Viator's catalog of tours, attractions and experiences. From there you can narrow the results in four ways: by destination, by dates, by price range and by categories. Those filters are how the app takes you from the general idea to options that fit your plans and your budget.